At a public library consortium, an agent cleans up catalog records, sometimes hundreds in one request. The developer wants it able to fan out large jobs, learns that this is already on without any setting, and considers leaving the configuration short.

She is right about the default. In Claude Managed Agents (beta), the `multiagent_20261001` type enables dynamic workflows, runs suited to work with many pieces, when the agent is created or switched to this type without `workflows` or with `workflows: null`. The recommended practice is still to write `workflows` out in the agent's configuration. An omitted field means enabled at creation but leaves a disabled agent off on later updates, so a blank does not show what was intended.

Her catalog agent should state the setting and pair it with a system-prompt line saying when to start a run. An agent meant to go without would state `workflows: {"type": "disabled"}`.